Claude Code is a coding tool from Anthropic that puts Claude models directly in the terminal or in a supported IDE. Developers use it to delegate complex coding tasks while keeping transparency and control over the work. For individual consumers, a Pro, Max, or Ultra plan includes Claude Code together with the Claude web, desktop, and mobile apps under one subscription. The Claude apps suit writing, research, and analysis at work and at home, while Claude Code handles terminal-based coding workflows. Members of a Team or Enterprise organization follow separate setup guidance for those plans.